**Q: I'm writing the end-user guide for Claude Desktop on 3P with Microsoft Foundry, and we set `inferenceFoundryAuthFlow` to `broker`. Which browser tab should I tell people to look for?**

None, because the broker flow opens nothing in the browser. The broker is the operating system's native Microsoft identity broker, and sign-in happens in a system dialog. After the user clicks **Sign in with Microsoft**, Claude Desktop opens the operating system's native Microsoft account picker. The user selects a work account there or signs in to one. The dialog then closes, and the app closes its sign-in page. Your guide can describe just those steps. Each device must meet the OS identity broker's platform requirements for this flow.